**How long should I set my key to last?**

*There's an expiry option on the form for a new Anthropic API key. I only need it for "Building with the Claude API" on Claude Academy and don't want it running out halfway. What's sensible?*

In the Expires field of the Claude Console's Create key dialog, pick a period long enough for you to finish the course. The course gives 30 days as an example. If you expect to take longer than that, choose a period that covers your own pace.

You might not see the Expires field at all, because the fields in that dialog depend on your organization and your role.